"Keep this agent cheap" and "no workflows, please" lead to the same configuration step in the Claude Managed Agents beta. Saying nothing about workflows when creating a `multiagent_20261001` agent does not satisfy either request, since that type enables dynamic workflows by default and every agent in a workflow run uses tokens. The feature has to be shut off by name, and the setting that does so is:

```
workflows: {"type": "disabled"}
```